A thread in a Claude Code project (public beta) is the session Claude starts for one task. When a thread stops at the plan's usage limit, it waits, and by default it continues on its own once the limit resets. The work it does then counts against the next usage window. Someone who needs more usage than the plan includes can add usage credits to the subscription.